Before turning on a beta for multi-request answers, the maintainer of a data-notebook assistant lists which existing branches of the response handler would still be valid.

The beta is Resumable Messages in the Claude Messages API, which lets one turn span several requests. The handler branches on `stop_reason`, the field in each successful response that says why Claude stopped generating. On a request that enables Resumable Messages, five values follow the Resumable Messages steps and not the usual stop-reason steps and samples:

- `max_tokens`
- `tool_use`
- `pause_turn`
- `refusal`
- `model_context_window_exceeded`

The condition is attached to the request. Calls from the assistant that don't enable the beta keep the standard handling, such as raising `max_tokens` after a cut-off or sending the assistant content back after `pause_turn`. Calls that do enable it need the Resumable Messages procedure for those five values.